**When the audit calls a fix "small" or "large," what does that mean for my time?**

Those labels come from the effort scale in the seo-ai-visibility audit checklist, part of Anthropic's Small Business plugin. Small effort means one file or one field, done in under an hour. Medium effort means a page rewrite or a batch of edits. Large effort means structural work: new pages, a template change or a developer. Only the small level carries a time limit. Effort is one of two scores that each finding receives. The other is impact, which the checklist uses first when ranking findings.